**Only want web search limits from the Claude API org rate-limit list. Filter?**

Use the optional `group_type` query parameter on `GET /v1/organizations/rate_limits`, the beta List Organization Rate Limits endpoint. It narrows the entries to one type of rate-limit group, and for the web search tool the value is `web_search`:

```bash
curl "https://api.anthropic.com/v1/organizations/rate_limits?group_type=web_search" \
    -H 'anthropic-version: 2026-10-21' \
    -H "Authorization: Bearer $ANTHROPIC_API_KEY"
```

The parameter takes six values in total: `"batch"`, `"files"`, `"model_group"`, `"skills"`, `"token_count"` and `"web_search"`. To see only the model-family entries, for instance, you would pass `model_group`.